Why is a page missing from Google? Which queries and pages are losing clicks? Which pages rank well enough that they should be getting more clicks than they do, and what title and description fixes apply to them? These questions, together with a sitemap and robots.txt check, are what the Claude marketplace listing says the skills of one plugin address. That plugin is Google Search Console by PaidSync.ai.